**Q: Someone told me there's a plugin that tests Claude Code skills for you. How do I get it? I switch between the terminal and VS Code.**

That's the skill-creator plugin, which automates comparing results with and without a skill. In a terminal, launch Claude Code by running `claude`, and then enter this at the Claude Code prompt, not in your shell:

```text
/plugin install skill-creator@claude-plugins-official
```

In the VS Code extension, and likewise in the desktop app, you install the plugin from the official marketplace. After installation, ask Claude to evaluate one of your existing skills with skill-creator.